A frontend developer has a pull request ready late in the afternoon and saw some alert chatter earlier. Before merging, he wants to know how things stand, and he wonders whether the team needs a scheduled status job for moments like this.

The On-Call Kit's `templates/routines.md` (repository anthropics/oncall-kit) says it does not: on-demand answers need no standing routine, meaning no recurring job pasted into the channel. For current status, anyone can simply ask in the channel where Claude is present, for example:

```
@Claude what's the state of things — safe to merge?
```

This fits how the kit keeps costs low. Standing work is where agent token spend lives, and the kit deliberately has no polling status service. Its scheduled weather report is opt-in, and asking directly works without it.